A team that wants one Claude Tag Bundle credential to cover a dozen separate path prefixes can't list them all. The Claude Tag API, in beta for Claude Enterprise organizations only, allows 8 at most in `path_prefixes`, and each can be up to 128 bytes. Hosts go in `allowed_hosts`, which needs at least 1 entry and takes up to 100. The name is measured in characters rather than bytes, with `display_name` capped at 255. Breaking any of these limits yields status `400` without an error code.